A mod in a plugin makes Claude Desktop leave out the plugin's whole `hooks` directory when it copies the plugin to the host of an SSH remote session. The plugin runs on the host without its hooks, and the mod doesn't run there either. Hooks also stay on the device for a plugin that declares `userConfig` options or dependencies, and for a plugin from a marketplace that the user added from a folder or file on the device.